**Credentials behind a `claude-agent-sdk` release**

Uploading the Claude Agent SDK for Python to PyPI takes no secret at all, since PyPI trusted publishing covers that step. Other parts of the release do need stored secrets, two in total. Pushing directly to the `main` branch relies on an SSH key, stored as `DEPLOY_KEY`. Generating the changelog and running the end-to-end (e2e) tests rely on `ANTHROPIC_API_KEY`.